`ant apply`, the Anthropic CLI command that manages resources as code, was extended twice around vaults after its debut in version 1.30.0. Version 1.34.0, dated 2026-09-18, gave it the ability to manage vaults. Version 1.41.0, dated 2026-10-14, then made it resolve file paths that appear in a deployment's `vault_ids` field.